Revenue growth of 400% in a single year is the figure that the team at one Oregon law firm reported, alongside a cut in drafting turnaround from months down to days. Anthropic's customer case study presents these as outcomes at a firm using EvenUp, the Claude-based AI platform built for personal injury practices.